Passengers using a ferry operator's chat keep seeing "Could not load page." The app prints that message whenever Claude requests the harbor's notices page alongside the operator's `seat_count` function and no page content appears in the reply.

Nothing has failed. In a Claude API response, a `server_tool_use` block (a call to an Anthropic-run tool such as `web_fetch`) with no matching result block is unfinished, and its result arrives in a later response. The API returned early so that the client function could run first.

To continue, run `seat_count` and send back a user message with only the client result, using the same `tools` array as before:

```json
{
  "role": "user",
  "content": [
    {
      "type": "tool_result",
      "tool_use_id": "toolu_01PjgRJLbXrXEMZwDNYLnBqk",
      "content": "42 seats left on the 18:10 sailing"
    }
  ]
}
```

A request that drops the waiting tool fails with a 400 ending ``but no `web_fetch` tool was provided``.